Agent Statuses is a tag of the Zoom Contact Center API with 5 operations, and its paths use the name `system_statuses`. In the Zoom plugin's Contact Center inventory, GET lists system statuses and POST creates one, while GET, PATCH and DELETE with a `{statusId}` get, update and delete an individual status.

```
GET    /contact_center/system_statuses             listSystemStatus
POST   /contact_center/system_statuses             createSystemStatus
GET    /contact_center/system_statuses/{statusId}  getAStatus
PATCH  /contact_center/system_statuses/{statusId}  updateSystemStatus
DELETE /contact_center/system_statuses/{statusId}  deleteSystemStatus
```